**If I start a project in Cowork on my laptop, is it stuck on that machine?**

Usually it isn't. A project in Claude Cowork is a dedicated workspace that groups related tasks and has its own files, context, instructions, and memory. Projects work the same way in Cowork and in Claude. New projects that you create in Cowork are saved to your Claude account, so you can pick them up from your other devices.

One exception applies to Team and Enterprise plans that don't have Chat and Cowork unified. On those plans, a project created from an existing folder on your computer stays on that computer and isn't saved to your Claude account. All of this describes classic projects, as opposed to the new version of projects that is in beta.